**Shared storage in Claude artifacts**

Shared storage is what lets some Claude artifacts save information that everyone who opens them can see. The items in a shared tracker are an example: what one person saves there is visible to others who open the artifact. Only some artifacts work this way, so check whether an artifact uses shared storage before you enter sensitive information into it.